**Memo to finance and platform: what one session can spend and touch**

We plan to let a Claude Managed Agents (beta) agent sort supplier catalogs with dynamic workflows, in which the agent writes a workflow and starts a run of many agents. Here are answers to the three points raised.

**The spending ceiling.** A session budget limits the session's total spend, and workflow runs count toward it. It has to be supplied when the session is created, because adding one afterward isn't possible. At the ceiling, runs pause. Lifting the budget higher or removing it lets the runs it paused pick up again.

**The number on the approval form.** The field `max_list_cost.amount` is expressed in cents. The approved $250.00 is written `"25000"`, and a $5 trial is written `"500"`. Anyone who sees `"25000"` in the configuration shouldn't take it for $25,000.

**What the extra agents can use.** An agent that the workflow defines gets just its system prompt from the workflow. It uses the session agent's model, so the model chosen for the session agent is the one these agents run on. It also receives the session agent's `tools`, `mcp_servers` and skills, and each tool's permission policy still applies. Getting all of them is how the platform behaves today, without a guarantee from the API.

**One item for the platform team before launch.** If we later add existing agents to the roster (the agents a coordinator delegates to) or to `workflows.predefined_agents`, check their custom tool names first. A tool named `ant__...` on any of them causes new sessions to fail with a 400, even when the session's own agent has no such tool.